An advisor's wealthier households keep adding private-market funds, and he reconciles separate statements by hand before every review. He wants to know what his alternatives provider offers for this inside Claude.

His provider, iCapital, described the same pressure in Anthropic's September 14, 2026 announcement of Claude for Financial Advisors, a suite of connectors and workflow skills. It said that as private markets become a larger part of client portfolios, advisors need easier ways to navigate complexity. iCapital said it combines a comprehensive marketplace with the data and infrastructure to manage specialized investments, and that connecting that data through Claude "helps turn investment intelligence into actionable insights."

In practice, the advisor can choose iCapital during the plugin's guided setup. The plugin's Alternative investments brief skill pulls a household's alternative investments from iCapital or Addepar into a meeting-ready summary, shown alongside the rest of the portfolio.